Choosing a container or VM for Claude Code doesn't rule out per-command limits as well. You can keep the outer environment boundary and gain restrictions on shell commands, enforced at the operating system level, inside it. To get both layers, run Claude Code's built-in sandboxed Bash tool within the container or VM; the isolation approaches can be combined this way.